A release engineer reviews a command that a deployment agent wants to run, `./deploy.sh`, and approves it after lunch. By then the file's contents are different from what she inspected.

Claude Managed Agents sessions created with async tools let the agent keep working while a call waits, and that limits what an approval means. A `user.tool_confirmation` covers the call's input. It doesn't cover files, the shell's working directory or the shell's variables, all of which other calls can change during the wait. She approved the text `./deploy.sh`, and the script behind it stayed open to edits.

Two related behaviors matter for her review screen. A call that she allows can start while an earlier call is still waiting, so a pending approval doesn't hold later ones in line. The agent can also reach the same goal another way before she answers at all.